**The engagement column in an eval hill-climb**

An engagement column tracks a leading indicator that the mechanism being tuned in a Claude-powered app actually fired: how often the agent wrote to memory, called the tool or produced the artifact. The `/claude-api hillclimb` loop keeps it distinct from the score, separating "did the mechanism engage" from "did it help." It complements the wiring probe, a check run before the loop starts. The probe establishes that the mechanism can work, and the engagement column establishes that it did work in a given round.